**Why would an agent that only uses MCP tools get cut off mid-turn?**

*Ours never touches `bash`. It chains MCP calls on self-hosted Claude Managed Agents, and a long run ended with `tool_use_limit_reached_error`. I figured avoiding sandbox tools would avoid limits.*

An MCP-only agent is the typical way to reach this limit. The turn ends once the session's primary thread has produced 500 replies in a row that call tools, with no answer in between from a client or from a worker (the process that runs tools such as `bash`). An agent that calls only MCP tools can build up such a streak. The 500-reply limit is fixed, and you can't change it. Sending a `user.message` continues the session. The same error type has one other cause, replies running out of room during a tool call.